**Reference: the `<state>.json` state-policy config**

The fraud-detection skill in Anthropic's healthcare plugin (repository anthropics/healthcare) describes each state's Medicaid policy documents in a small config file. The crawl instructions in `state-policy/CRAWL.md` define its format.

*Name and location.* The file takes the state's 2-letter code in lowercase and is a sibling of `ny.json`, whose shape it copies.

*Fields.*

```
name
kind: "state-policy"
state
index
fetchVia
out: "policy/<st>"
docs: [{title, detector, url, pp}]
```

*Rules for particular fields.*

| Field | What goes in it |
|---|---|
| `kind` | The value `"state-policy"`. |
| `fetchVia` | `"browser"` if curl gets a 403 error, and `"curl"` otherwise. |
| `out` | The pattern `"policy/<st>"`. |
| `url` in each doc | The actual PDF href when it was found, or `null` when reaching it needs a deeper click. |
| `detector` in each doc | The ID or IDs of the detectors that the document would inform. |

Detectors are the skill's deterministic checks on claims, and each is known by a D-number. The IDs offered for tagging state documents are D4, D15, D16, D19, D20, D23 and D3, and one document can carry more than one.

*How the files are to be used.* The crawl aims for 51 of these configs along with a completed `STATES.md` checklist. At that point the script `fetch-reference.js` gains one handler, `state-policy`, covering all of them. It reads `state-policy/*.json` and saves each `docs[].url` to `data-cache/reference/<q>/policy/<state>/<slug>.{pdf,txt}`.